A new technical lead at a game studio inherits a list of environment IDs with no notes. He hopes his predecessor left some labels or explanations on the environments themselves.

The Anthropic Terraform provider (public beta) exposes three such fields through its `anthropic_beta_environment` data source. `name` is the environment's human-readable name. `description` is text provided by a user, and it is null when unset, so his code should allow for a missing value. `metadata` is a Map of String holding user-provided key-value pairs. All three are read-only in the data source.

```hcl
variable "environment_id" {
  type = string
}

data "anthropic_beta_environment" "inherited" {
  environment_id = var.environment_id
}

output "labels" {
  value = {
    name        = data.anthropic_beta_environment.inherited.name
    description = data.anthropic_beta_environment.inherited.description
    metadata    = data.anthropic_beta_environment.inherited.metadata
  }
}
```